**Metadata versus content in the Claude Files API (TypeScript SDK)**

A file stored with the Claude Files API has two sides. One is its metadata, meaning descriptive fields such as the name and the size. The other is its content, the bytes themselves. The Claude API TypeScript SDK gives each side its own method, and both methods accept the file's ID, a string such as `file_011CNha8iCJcU1wXNR6q4V8w`, directly as their argument.

For the description, call `client.files.retrieveMetadata`. It suits a program that already holds an ID and wants only that one file's name or size:

```typescript
import Anthropic from "@anthropic-ai/sdk";
import fs from "fs";

const client = new Anthropic();

const meta = await client.files.retrieveMetadata("file_011CNha8iCJcU1wXNR6q4V8w");
console.log(meta.filename, meta.size_bytes);
```

Here `filename` is the name and `size_bytes` is the size counted in bytes.

For the content, call `client.files.download`. Awaiting it produces a response object rather than the bytes, so a second `await`, on `response.arrayBuffer()`, has to come before anything is written or processed. Putting the file on local disk is therefore a sequence of three statements: obtain the response, convert its body to a Node.js `Buffer`, and write the buffer.

```typescript
const response = await client.files.download("file_011CNha8iCJcU1wXNR6q4V8w");
const content = Buffer.from(await response.arrayBuffer());
await fs.promises.writeFile("output.txt", content);
```

Both methods live on `client.files` and need no beta header, since the Files API is out of beta. That usage requires `@anthropic-ai/sdk` 0.119.0 or later. Amazon Bedrock and Google Vertex AI do not offer the Files API.